**Comparing the two halves of the Lindo AI toolset**

The Claude marketplace on claude.com has a plugin listing for Lindo AI, which describes Lindo AI as a website builder platform for agencies. The Lindo AI extension for Claude comes with ten tools, meaning named actions that it offers inside Claude. They divide evenly into five for web content and five for client administration.

| | Content tools | Client and credit tools |
|---|---|---|
| Subject | Websites, pages and blog posts | Clients, website assignment, magic login links and credits |
| Names starting with `create_` | `create_website`, `create_page`, `create_blog` | `create_client` |
| Names starting with `list_` | `list_websites` | `list_clients` |
| Other names | `publish_blog` | `assign_website`, `generate_magic_link`, `allocate_credits` |
| Number of tools | Five | Five |

Each half has exactly one listing tool: `list_websites` on the content side and `list_clients` on the client side. The halves differ in how the other four tools are spread. Three of the content tools are creation tools, one each for websites, pages and blog posts, and `publish_blog` completes that group. On the administrative side only `create_client` is a creation tool, while the other three match separate tasks that the listing names: assigning websites, generating magic login links and allocating credits.

Taken together, the full set is `create_website`, `create_page`, `create_blog`, `publish_blog`, `list_websites`, `create_client`, `list_clients`, `assign_website`, `generate_magic_link` and `allocate_credits`.